One conversation hasn't been enough for Tomás, who designs a language-learning app. Learners start eagerly and then drift away, and he wants to see how their habits change across days and weeks.

Diary studies suit this goal. The user-research skill, part of the Design plugin in Anthropic's knowledge-work-plugins repository, lists diary studies as best for understanding behavior over time, and change over time is what Tomás is asking about. The skill gives a sample of 10-15 participants and a duration of 2-8 weeks.

He should recruit ten to fifteen learners and tell his team that the study may take from two weeks up to eight. That upper limit is the longest among the skill's six methods. User interviews and A/B testing run up to 4 weeks in the skill's table, usability testing and surveys up to 2, and card sorting takes 1 week.